**Glossary of terms for Claude token counting**

**Token counting.** A Claude API feature, served at `/v1/messages/count_tokens`, that reports a message's size before the message is sent. The result, `input_tokens`, is an estimate, and the number used during message creation can differ by a small amount. Knowing the size early helps a prompt fit the model's context window and stay within the limits of the usage tier.

**Prompt caching.** A separate Claude Platform feature that caches prompt prefixes so that repeated prompts cost less and respond with lower latency. It makes repetition cheaper, while token counting measures size.

**Tokenizer.** The component that splits text into tokens. The counting endpoint has none of its own and applies the tokenizer of the `model` named in the request. Two models with different tokenizers can therefore yield two different `input_tokens` values for identical text.

**Claude Opus 4.7 tokenizer.** The tokenizer that first appeared with Claude Opus 4.7. Claude Fable 5, Claude Fable 5.1, Claude Fable 5.2, Claude Mythos 5, Claude Mythos 5.1 and Claude Mythos 5.2 all use it. A prompt counts the same on all six, so one measurement serves the whole group.

**Thinking block.** An entry of type `thinking` in an assistant turn's `content` list, holding the model's reasoning.

**Current-turn thinking.** Thinking in the assistant turn now in progress. It counts toward input tokens whichever way the model treats older turns.

**Previous-turn thinking.** Thinking blocks from earlier assistant turns. Their cost depends on the model:

- A model that keeps all prior turns has them counted, on top of the current turn's thinking.
- A model that keeps only the last turn has them stripped by the API, and they contribute zero tokens.